The diagnosis is done at a translation agency: the certificate authority (CA) that its install relies on isn't active, and Claude can't use the glossary tool. The developer now has to choose between adding the CA and starting over with another one.

For an MCP (Model Context Protocol) tunnel in Claude Enterprise, an inactive CA makes Anthropic reject the proxy's certificate, and the proxy logs `tls handshake failed` on each request. The remedy follows from the reason the CA is inactive:

- **Your own CA was never added:** ask an Owner (Owner or Primary Owner) to add it to the tunnel.
- **The CA was revoked or has expired:** replace the tunnel's CA.

Comparing the CA's fingerprint with **Certificates** on the tunnel's page in claude.ai is the check that comes first. A tunnel holds two CAs at most.